A genealogy site's census tool returns thousands of rows for a common surname, when the user only cares about one county and decade. The developer has been truncating results by hand to keep the conversation small and sometimes cuts off the right family.

With programmatic tool calling, Claude calls the census tool from Python code inside a code execution container. The results the site sends back go to that running code. Intermediate tool results are not loaded into Claude's context window, and Claude receives the final output once all code execution completes. The script can narrow the full set of rows to the matching households first.

Setup takes the code execution tool at `code_execution_20260120` or later, `allowed_callers: ["code_execution_20260120"]` on the census tool, and a supported model such as `claude-opus-5-6`. Claude Haiku 4.5 lacks support.